**Writing typed models for Claude's code execution tool. What goes in and comes out for reading a file versus making one?**

Both are commands of the `text_editor_code_execution` sub-tool, which Claude calls and the Claude API runs server-side.

For `view`, the input has a `path`. The result returns `file_type`, `content`, `num_lines`, `start_line`, and `total_lines`.

For `create`, the input has `path` and `file_text`. The result returns `is_file_update`, which says whether the file already existed. This input:

```json
{"command": "create", "path": "new_file.txt", "file_text": "Hello, World!"}
```

produces this result content when the file is new:

```json
{"type": "text_editor_code_execution_create_result", "is_file_update": false}
```